**Practice exercise: sorting four support tickets for a Claude router**

You are designing automated ticket routing with Claude. Three of your intent categories and their subcategories are:

- **Account management:** password reset, account access issues, billing inquiries, subscription changes
- **Technical issue:** hardware problem, software bug, compatibility issue, performance problem
- **Emergency support:** critical system failures, urgent security issues, time-sensitive problems

Decide how each ticket should be treated.

1. "I forgot my password."
2. "¿Por qué me cobraron dos veces este mes?"
3. "Everything is down and none of our staff can work."
4. "Since the update I can't get in. Is it me or your app?"

**Answers**

1. Account management, password reset.
2. Account management, billing inquiries; the customer asks in Spanish about a double charge. Claude can classify tickets in various languages without separate models or extensive translation processes, which traditional machine learning (ML) typically requires for each supported language. Language might still influence where the ticket goes.
3. Emergency support, critical system failures. The ticket also shows why intent is not the only criterion. Urgency, customer type, SLAs and language can affect routing and prioritization, so consider them when you build the system.
4. This one is ambiguous, since it could be an account access issue or a software bug. Traditional ML systems often struggle with such inputs, frequently assigning the wrong class or falling back on a catch-all category. Claude is better able to interpret context and nuance, such as the mention of an update. That can potentially lower the number of misrouted or unclassified tickets needing manual intervention.